**`tool_choice` values and thinking modes in the Claude API**

`tool_choice` is the Claude API parameter that governs tool selection, and its compatibility depends on the thinking mode. The values `auto` and `none` work with adaptive thinking and with extended thinking, which is deprecated. The values `any` and `tool`, which force tool use, return a 400 error when combined with extended thinking. Adaptive thinking accepts those two forcing values, except on models that don't support forced tool use.